**How long a Message Batch takes**

A Message Batch, a set of requests sent to the Claude API together, usually completes quickly: most batches finish within an hour. That is the common case and not a guarantee, since a batch can take up to 24 hours. Choose a Message Batch only when the app can wait for Claude's replies. If a person needs the answer now, send a standard request.